**What does Claude do when it runs out of work before my slow tool finishes?**

*I'm using async tools on the Claude Messages API, so my app marks a slow call as running and Claude continues. But sometimes there's nothing left to do. Is there some built-in pause, and does my job get dropped if the turn ends?*

The pause is the wait tool, and your application is responsible for it: you declare it in `tools` and you answer its calls. Claude calls it when it has nothing more to do or say until a result comes in.

Claude may also end its turn, for instance to answer the user. Neither choice drops your job. In both cases the slow call stays running until a later message brings its outcome.